**Q: Besides the Messages API, which parts of the Claude Platform API can we use under Anthropic's BAA? I mainly care about counting tokens and computer use.**

Both are eligible. On the Claude Platform first-party API, Anthropic's Business Associate Agreement (BAA) covers the Token Counting API, the Models API, the Org Management API, the Compliance API and Computer Use as Eligible Services on a HIPAA-ready API organization. This coverage applies under versions of the BAA accepted after 4/1/26, so confirm which version your organization accepted. Don't confuse API Computer Use with Claude Code Computer Use (beta), which is a different feature and is not covered under the BAA.